Moving a Zoom Mail thread to the TRASH folder and deleting it are separate API operations with separate granular OAuth scopes. In the Zoom plugin's granular scopes reference (Anthropic's knowledge-work-plugins repository), trashing uses `email:write:trash_thread`, taking a thread out of TRASH uses `email:write:untrash_thread`, and deletion uses `email:delete:thread`. Updating a thread is listed under the `write` action as `email:write:thread`. Reading is split in two: one thread needs `email:read:thread` and the mailbox's thread list needs `email:read:list_threads`. Every one of these scopes also comes with an `:admin` form.